Turning raw conversation history into structured recall, so that an agent improves from its own transcripts, is the goal that Anthropic's "Agents that remember" workshop sets for its third stage. The method is to have a model go over a Claude Managed Agent's earlier session transcripts and its current memory store in a batch job. The distilled memories are written to a new memory store. This job is called Dreaming, and the workshop introduces it after the live memory store under the heading "consolidate past transcripts".